A custody operations manager needs to move 180 on-chain wallets into Tres Finance. He asks whether they go in a single request, and whether a few failures would force him to start over.

The tres-wallets-upload skill in the TRES Finance plugin for Claude Code tells Claude to split any batch of more than 100 wallets into chunks of 50 and to call the upload mutation, `updateBatchInternalAccounts`, sequentially. His 180 wallets become three chunks of 50 and one of 30.

After the calls, Claude parses `validationResults`, the part of the response that reports problems, and surfaces any `issueType` or `errorMessage` to the user. It shows the success count along with any failures. If some wallets fail, the skill has Claude offer to retry just those wallets, so the manager does not need to resend the whole batch.